**`versions().download()` for organization plugins (Anthropic Rust SDK, beta)**

`download(VersionDownloadParams)` on `client.beta().organization().plugins().versions()` fetches the content of one version of an organization plugin. In the Anthropic Rust SDK this beta method sends `GET /v1/organizations/plugins/{plugin_id}/versions/{version}/content`. Awaiting it returns a `ByteStream`, which sets it apart from `retrieve` on the same resource, whose result is a `BetaPluginVersion`.

```rust
// params: VersionDownloadParams; returns ByteStream
client.beta().organization().plugins().versions().download(params).await
```